Claude Models on Google Cloud (Anthropic managed) and Claude Platform on AWS are two platforms where an Admin API key isn't the credential to use. An Admin API key is the kind of key that works with Anthropic's organization management and reporting APIs, such as the Admin API. On either of these cloud platforms, a program authenticates with that platform's own credentials in its place.